**Q: Two tickets on my desk for our Claude Enterprise MCP tunnel: the CA expires soon, and a connect token got pasted into a shared chat. Which first?**

The leaked token. When a tunnel credential leaks, responding to the leak comes ahead of everything else, including expiry tracking and renewal. Pick up the certificate authority (CA) replacement once the leak response is handled, and keep its date in view, because an expired CA makes requests through the tunnel fail.

The priority is the same on a research preview tunnel, meaning one whose page in claude.ai has a **Beta** badge or **Beta token**, or no **Connect tokens** section. Such a tunnel has upgrade guidance to read before the renewal procedures, but a leak still goes first.